Windmill, as its Windmill HR listing in the Claude marketplace describes it, is an AI-powered performance review platform built for People Ops teams. The Windmill HR connector is the piece that links the platform to Claude. According to the listing, it brings the whole review workflow into Claude, so a user asks for what they need in ordinary language. The listing puts it this way: "Instead of clicking through dashboards, just ask."